**Walkthrough: a game master that enters combat without touching `system` or `tools`**

A text adventure runs on `claude-haiku-5-5` through the Claude API and returns Claude's thinking blocks on every turn. Claude Haiku 5.5 has preserved thinking, so each request gets a prefix check, which verifies that the `system` prompt, `tools`, and messages before each thinking block haven't changed.

The first design regenerated the system prompt when the game moved from exploration to combat, and it inserted a dice tool into `tools` at the same moment. Each step alone is enough to invalidate all the thinking in the session so far. Rewriting an old message is narrower, since editing turn 2 leaves turn 1's thinking valid, but it still invalidates the existing thinking from turn 2 onward. Only an update placed at the end keeps all of it valid.

The revised design works like this:

1. **At session start**, build `system` and `tools` once and store them. Every later request sends that stored copy.
2. **When combat begins**, append the combat rules as a system message, meaning an entry in `messages` with `role: "system"`.
3. **When the dice tool is needed**, add it in a system message instead of editing `tools`. Removing a tool is handled the same way. Rewording a tool inside `tools` would fail the check, and so would gaining tools there when an MCP server connects.
4. **When values change**, such as hit points, state the new numbers in the newest turn.
5. **After combat ends**, leave those earlier updates where they are and append another message.

Step 2 suits instructions that the studio wrote itself. If players could edit some text, such as shared house rules, an appended system message wouldn't be the right approach, because text that other people can edit is handled differently.